BAA plus Legacy ZDR is the one pairing that sends Enterprise Frontier Safeguards (EFS, in beta on Claude Platform on AWS) to a new organization. BAA stands for a Business Associate Agreement with Anthropic, and Legacy ZDR for a Legacy Zero Data Retention arrangement. When your company has both, leave your current organization out of the confirmation that it is free of protected health information (PHI). The warning covers both channels: the Verification Portal and your Anthropic account team.